**Trailing whitespace and structured outputs in prefilled requests**

Trailing whitespace is one of two things that turn a prefill into a 400 error on Claude 4.5 and earlier models, which otherwise accept prefills unless retired. (A prefill is the developer's own `assistant` message, sent last in `messages`.) The second is setting `output_config.format`, the structured outputs option, in the same Messages API request. Each error's `message` states the cause. The first entry below is rejected for its final space, while the second has none:

```json
{"role": "assistant", "content": "The answer is "}
```

```json
{"role": "assistant", "content": "The answer is ("}
```